Two kinds of account take part when an agency tries out Claude Code with Claude for Government on one machine ahead of deploying it broadly. Installation comes first and uses an administrator account, which puts the configuration in the system location that the device's operating system calls for. Verification comes second and is done as an ordinary user. The configuration being installed is Claude Code's managed settings, such as a `managed-settings.json` file, which send users to the agency's gateway sign-in. Claude for Government offers Claude Code in early access.